**From raw text to an answer: the order of work in a basic LlamaIndex RAG build with Claude**

Getting from a text file to an answered question starts with configuring a language model and an embedding model. After that, the data is downloaded, then loaded, then indexed. A query engine is created from the index, and querying comes last. That sequence of six stages is the outline of "RAG pipeline with LlamaIndex", a Python notebook published in the Claude Cookbook on March 1, 2024, which builds a basic retrieval-augmented generation (RAG) pipeline on LlamaIndex with Claude Opus 5.5.